**Q: I already have a validation shell script. How do I get a plugin hook to run it?**

Use a command-based hook. In the create-cowork-plugin component schemas, from Anthropic's anthropics/knowledge-work-plugins repository, this hook type is meant for deterministic checks, while prompt-based hooks are recommended for complex logic. A command-based hook sets `"type"` to `"command"`, gives the shell command to run in `"command"`, and includes a `"timeout"`. Hooks are defined in JSON at `hooks/hooks.json`. The sample below runs a `validate.sh` script, using `${CLAUDE_PLUGIN_ROOT}` to point at the plugin's directory:

```json
{
  "type": "command",
  "command": "bash ${CLAUDE_PLUGIN_ROOT}/hooks/scripts/validate.sh",
  "timeout": 60
}
```